**My auth library has a switch that automatically links accounts with the same email. Can I turn it on for users who sign in with Claude?**

Only if the library follows every account-linking rule of Sign in with Claude (a beta feature), and that includes how it compares addresses. A loose match can treat different addresses as equal and let a user into someone else's account. When comparing the ID token's `email` claim with a stored address:

1. Lowercase only the letters A to Z in both. Built-in case functions might change other letters too, so avoid them.
2. Require the complete addresses to be identical. Keep dots and anything after a `+`.

When the addresses differ, leave that account unchanged. If the library doesn't meet all the linking rules, keep its email linking off and do the comparison in your code.